`classifierContext` is a field that a PostToolUse hook can use to annotate a tool call's result in Claude Code. The auto mode classifier, the model that reviews Claude's actions instead of prompting you, reads the field as application-provided context. It requires Claude Code v2.1.236 or later.  The annotation attaches to the result of the call, which is why it belongs to the PostToolUse hook.